**Q: Need raw frames out of the Zoom Video SDK so I can apply my own effects. How?**

Go through the raw data pipe. The Zoom plugin's Windows guide (`anthropics/knowledge-work-plugins`) shows that `GetVideoPipe()` on an `IZoomVideoSDKUser` returns an `IZoomVideoSDKRawDataPipe*`, which has `subscribe(resolution, delegate)`, `unSubscribe(delegate)` and `getVideoStatus()`.

```cpp
user->GetVideoPipe()->subscribe(resolution, delegate);
```

The delegate is your own callback object of type `IZoomVideoSDKRawDataPipeDelegate`, sitting at Level 5, the deepest level of the SDK's object hierarchy. It receives each frame in `onRawDataFrameReceived(YUVRawDataI420*)` and status changes in `onRawDataStatusChanged(status)`. On this path you convert YUV to RGB and render the frames yourself.